**Minimal `configs/customer.json`?**

*Sandboxed agent, Linked billing. Just need the contents.*

For an agent sandbox that bills one customer through Linked billing (Claude Platform OAuth, currently a Beta Service), the whole profile is:

```json
{
  "version": "1.0",
  "authentication": {
    "type": "user_oauth"
  }
}
```

Save it as `configs/customer.json` inside the sandbox's configuration directory. The authentication type is `user_oauth`, and no `client_id` belongs in it. When a profile carries a `client_id`, the SDK expects a refresh token in the file and refreshes the token itself. That conflicts with the sandbox design, in which the refresh token stays with your back end and the sandbox receives only access tokens.